**How to Submit Someone Else's Work to the Anthropic Terraform Project**

Contributors to anthropics/terraform-provider-anthropic agree to the Individual Contributor License Agreement v2.2, kept in the repository's CLA.md file. In it you represent that each of your Contributions, meaning original works of authorship that you intentionally submit to Anthropic, PBC, is your own original creation. Section 7 (Third-Party Work) gives a route for work that is not.

1. **Keep it apart.** Submit the third-party work to Anthropic, PBC separately from any Contribution.
2. **Say where it came from.** Identify the complete details of the work's source.
3. **Disclose the restrictions that you know of.** Give complete details of any license or other restriction of which you are personally aware. Related patents, trademarks and license agreements are included, and the duty is not limited to those three.
4. **Mark it.** Label the work conspicuously with this wording:

```
Submitted on behalf of a third-party: [named here]
```

5. **Report later discoveries.** Section 8 (Notification) commits you to telling Anthropic, PBC about any facts or circumstances you become aware of that would make your representations in the agreement inaccurate in any respect.

Your own Contributions are covered by section 6 (Support and Warranties). Unless applicable law requires otherwise or it is agreed to in writing, you provide them on an "AS IS" basis, with no express or implied warranties or conditions of any kind. That exclusion covers, without limitation, warranties or conditions of title, non-infringement, merchantability or fitness for a particular purpose.